**Q: My manager wants a report that combines our CRM data with what people said in three Slack channels. I have the Claude add-in in Word. Should I start there?**

Start in Claude Cowork instead. The rule of thumb is to choose Cowork over Claude in Microsoft 365 when the work pulls from many sources and ends in a deliverable, and a report drawn from a CRM and three Slack channels is exactly that kind of job. Building a brief from twenty source files fits the same pattern, and so does running a workflow on a schedule. The Microsoft 365 add-in is meant for the time you spend in the Office files themselves, editing them in place.